Eval hill-climbing means running a fixed eval, reading the failures, changing something in the codebase and running the eval again. The `/claude-api hillclimb` flow applies this loop to model migrations too, when a developer moves an app to a newer Claude model and needs its prompts tuned for that model. In a migration, the edits proposed each round should account for the new model's breaking changes and its behavioral shifts, so the model migration guidance is read alongside the loop.